**Hot reloading components in the email agent**

When a component file changes, the specified design of the anthropics/claude-agent-sdk-demos email agent hot reloads and invokes a callback with a `ComponentTemplate[]` argument, the array of component configurations. The TypeScript method responsible is `watchComponents`, which takes that callback as `onChange` and returns `void`. Fetching the full set of templates directly is the job of `loadAllComponents()`, whose return type is `Promise<ComponentTemplate[]>`. Both methods are members of the `ComponentManager` class.

```typescript
watchComponents(onChange: (components: ComponentTemplate[]) => void): void;
```